Authentication method determines which extra AWS hosts a firewall must allow for Claude Desktop on third-party (3P) with Amazon Bedrock. Only profile auth needs the STS token exchange hosts, `sts.<region>.amazonaws.com` and `sts.amazonaws.com`. In-app AWS sign-in and named profiles on IAM Identity Center need `oidc.<sso-region>.amazonaws.com` and `portal.sso.<sso-region>.amazonaws.com`. Don't assume the SSO region matches the one used for inference; read it from the profile's `sso_region` or from the `inferenceBedrockSsoRegion` setting.